The limit `traces.max_content_bytes` on a Claude API telemetry destination (beta) counts bytes of "content" in each exported OpenTelemetry span, and the word has a defined meaning there. Content is the prompts sent to the model and the responses it returns, along with the inputs and outputs of tools. These are the parts that the API shortens when they exceed the limit, which is in force when `traces.content_mode` is `content`.